**Ethics hotline: an HR matter and outside SOX control scope, right?**

Not according to the audit-support skill in Anthropic's finance plugin. It names a whistleblower or ethics hotline as an entity-level control, which it defines as a broad control operating at the organizational level and affecting multiple processes. The skill places two more items in the same category: fraud risk assessment together with anti-fraud programs, and management monitoring of control effectiveness. When a team uses the skill to map its SOX 404 controls, the hotline, the anti-fraud work and management's monitoring therefore all sit among the organization-wide controls. The skill supports SOX compliance workflows and states that it does not give audit or legal advice.